A change of multiagent type on a Claude Managed Agents (beta) agent replaces the entire `multiagent` block. That makes the following block the wrong tool for removing the advisor model from an agent on the older `coordinator` type:

```json
{"type": "multiagent_20261001", "advisor": {"type": "disabled"}}
```

The agent's `agents` list would be dropped, and `subagents` and `workflows` would take their defaults, which are on. A `coordinator` agent instead has its block resent, same type, without the advisor entry.